**Q: Command to launch the chief of staff exercise in agent-sdk-workshop?**

Run this from the root of Anthropic's agent-sdk-workshop repository:

```bash
./workshop breakout chief-of-staff
```

You then have two choices. Pressing Enter runs the default task, which is board meeting prep for the startup CEO in the scenario. Typing your own task runs that instead, for example:

```text
Prep me for the Ironvane Freight Systems call on Thursday.
```

Mind the directory: the command starts from the repo root, even though the breakout itself is in `02-breakouts/chief-of-staff`. Run the agent again after each change you make to `config.py`.